# Worked example: subagents and Claude Haiku 5.5 in Claude Code 2.1.293

A developer on the Anthropic API runs Claude Code 2.1.293 with several custom subagent types and a mod, an extension that hooks events and registers tools. The features below come from 2.1.292 and 2.1.293.

**The Haiku model and its price.** Version 2.1.293 made Claude Haiku 5.5 (`claude-haiku-5-5`) the default Haiku model on the Anthropic API, with a 1M context. A prompt of 60K tokens falls under the $0.10/$0.50 per Mtok (million tokens) rate. A prompt of 150K is over 100K, so $0.50/$2.50 applies.

**Effort.** The developer asks for a sub-agent at a particular effort level. The Agent tool's `effort` parameter, added in 2.1.292, lets Claude run it at that level.

**Names.** An agent name of 300 characters is rejected, because 2.1.292 allowed at most 256. A `name` of that length in a skill or plugin file would be ignored.

**Status line.** The developer's script reads `agentType`, which 2.1.293 added to the `subagentStatusLine` payload, to distinguish one custom subagent type from another.

**The mod.** It registers a tool through `$.tool.register` with `isDeferred` set to `false`, so the schema is in the prompt from the start rather than behind tool search. From 2.1.292 it can also:

- see workflow agents in `agent.spawn`, with their run and index, and refuse them;
- pass `prompt` and `system` to `$.model.complete` as blocks of text, marking a block `cache: true` to cache the request up to it;
- hook `prompt.autocomplete` to add rows to the prompt box's autocomplete list.